**New to MCP Apps here. How does my widget find out whether the person using Claude is in dark mode, and where do the colors and fonts come from?**

Claude hands your widget a `hostContext` object during the `connect()` handshake of the `App` class from `@modelcontextprotocol/ext-apps`. Three of its fields matter for theming:

- `theme` is either `"light"` or `"dark"`.
- `styles.variables` holds CSS custom properties for colors, fonts, border radii and border widths.
- `styles.css.fonts` holds `@font-face` rules for Anthropic Sans, served from `https://assets.claude.ai`.

Read the initial object with `getHostContext()` after `connect()` resolves. For the fonts to load, your UI resource's `_meta.ui.csp.resourceDomains` has to include `https://assets.claude.ai`.